**Moving frame processing off the Zoom callback**

To keep raw video flowing without delay or loss, an application should hand each frame to a separate thread and get out of the way. That takes three steps: record the dimensions from `GetStreamWidth()` and `GetStreamHeight()`, duplicate the pixel data with `memcpy`, and enqueue the result.

```cpp
copy.width = data->GetStreamWidth();
copy.height = data->GetStreamHeight();
memcpy(copy.buffer, data->GetYBuffer(), data->GetBufferLen());
frameQueue.enqueue(copy);
```

This copy-and-return approach is what the Zoom plugin's raw video capture guide advises for the Zoom Windows Meeting SDK callback `onRawDataFrameReceived(YUVRawDataI420* data)`.